Speed, effort and inference region for a Claude Managed Agents agent are all set in one place, the model field written as an object. An `effort` value ranges from `low` to `max`. Setting `inference_geo` to `"us"` or `"global"` is possible for Claude 4.6 and later models. Adding `"speed":"fast"`, as in `{"id":"claude-opus-5-5","speed":"fast"}`, enables what is called fast mode, which Anthropic's launch-your-agent reference limits to three models: Opus 5.5, Opus 5 and Opus 4.8.